**Does Box test new AI models on its customers' actual documents?**

No. Box, an Intelligent Content Management platform, runs its model evaluations on expert-built test cases, not on actual customer content. What it grades are the deliverables that AI agents produce. For each task, an expert writes a rubric, a set of weighted criteria that the deliverable is scored against. Those rubrics include traps that penalize a model for confidently stating something the documents don't support, so an unsupported claim delivered with confidence lowers the score.